Out of habit, a bioinformatician opens a terminal each morning, and he is searching for the command that launches the newer version of his research assistant. Previously he typed:

```
claude-science
```

That command belonged to the old Claude Science desktop app, which was opened either that way or through the separate Claude Science app. The desktop app has closed, with access ending on December 16, 2026 (January 8, 2027 for Enterprise).

The current Claude Science is opened somewhere else: in a chat in Claude on web, desktop, or mobile. It is part of Claude and adds tools for scientific research to those chats. So he should go to claude.ai, or open Claude on desktop or mobile, and start a chat. A visit to claude.ai/science tells him whether Claude Science is on.